The expected access-denied errors of customer-managed encryption keys (CMEK) are entries that Anthropic's key check leaves in AWS CloudTrail. On Claude Platform and Claude Enterprise, every check that Anthropic runs on the key adds four of them. Because they are part of a normal check, their presence after the key is verified, attached to a workspace, or viewed on claude.ai doesn't by itself show that the key is set up incorrectly.